**I always thought Claude takes one system prompt at the top and that's it. Is `role: "system"` inside `messages` really valid?**

Yes, on certain platforms and Claude models. A mid-conversation system message is a `role: "system"` entry in `messages`, and Claude treats it as coming from you, the operator. Support isn't universal: only some platforms and some models accept it.

On the platforms that do, the accepting models include every model with preserved thinking. Those are the models where changing the top-level system prompt can invalidate later thinking, so there you can append a system message and leave `system` untouched. Confirm the platform first, and confirm again if you switch to a model that may not accept these messages. A request that breaks the placement rules gets a 400 error.